A financial analyst wants help organizing her work, but her employer has not approved linking outside tools to her mail or calendar. A friend at a startup has the opposite situation and can connect everything. Both wonder whether the same assistant could serve them.

Going by its Claude marketplace listing, the Unpaid Intern plugin, billed as "a free second brain for work," can serve both. The listing says it has guided setup and works "with as much or as little as your company allows, from fully connected to chat only." The friend can take the fully connected end of that range. The analyst can use the chat-only end, with no tools connected. If her company later permits a connection, the plugin's `/connect` command adds another work tool or picks up where setup left off.